How many vCPUs does a self-hosted Claude Managed Agents server need when workflow runs keep it busy? The answer is 4 per server if those runs often come close to 128 simultaneous workflow agents, which is what one server runs with `scheduler.max_concurrent_turns` at its default. Workflow agents are the agents started by a dynamic workflow script (beta) that another agent wrote for a large task. Docker Compose users meet the CPU figure by sizing the host. Kubernetes users enter it in the server values file as `requests.cpu` under `server.resources`.